Context editing and compaction are different Claude API features. Context editing prunes: what it clears is removed, with nothing put in its place. Compaction summarizes instead. It has its own type, `compact_20260112`, and its own beta, `compact-2026-01-12`. That type isn't one of the two context editing strategies, which are `clear_tool_uses_20250919` and `clear_thinking_20251015` under the beta `context-management-2025-06-27`.